**My self-hosted Claude Agent SDK sessions start out light, but RAM keeps climbing the longer they run. Did I misconfigure something?**

Probably not, since memory growth over long sessions is a known limitation of the Claude Agent SDK in both TypeScript and Python. Every session runs in its own `claude` CLI subprocess, and its memory use rises with session length and tool activity. You have two remedies: cap how long a session may run, or recycle the subprocesses periodically. When sizing hosts, measure peak memory on a representative session run to your target length under your expected tool load instead of using the idle figure.